**Q: I assumed all three Claude for commerce implementations deploy to the same clouds. So I can point the Managed Agents version at Microsoft Foundry, right?**

That assumption doesn't hold. Claude for commerce is Anthropic's open-source blueprint for shopping and merchant agents, and its three implementations differ in where they run. The Claude Managed Agents path runs on the Claude API.

The wider choice of platforms belongs to the other two paths. Both the Messages API implementation and the Claude Agent SDK implementation run against the Claude API and also against Amazon Bedrock, Claude Models on Google Cloud (Google managed), Microsoft Foundry, or a gateway of your own. If Foundry is where your agent has to call Claude, build on the Messages API or Agent SDK runtime of the blueprint.